A freelance developer dislikes the way that the standard product comparison looks in a client's shopping assistant. His plan is to write a custom component and give it the same name as the standard one, hoping that his version wins.

That plan fails in the anthropics/commerce-agents repo. A custom component there is a `PresentationExtension`, and `build_tools` rejects any extension whose name collides with a built-in presentation component. An extension named `present_comparison` on the shopping agent would be refused, since that name is already taken, so he has to choose a name that no built-in uses.

He should also know that once the extension is accepted, its bytes join the cached tool list. The commerce-builder plugin covers that topic in a separate skill, commerce-prompt-caching.